**Q: Our C# service sends images to Claude, wants citations back, and occasionally inserts a system message partway through the conversation. Does any of that force us onto the beta endpoint?**

None of it does. In the Claude C# SDK, all of these are non-beta and used through `client.Messages.*`:

- vision
- citations
- search results
- mid-conversation system messages
- request and response headers

Your service can keep `using Anthropic.Models.Messages;` and build requests with that namespace's `MessageCreateParams`. A second class with the same name exists in `Anthropic.Models.Beta.Messages`, but it goes with `client.Beta.Messages.*`. For the features you describe, the non-beta class and the non-beta client path are the matching pair.